Debugging a multiagent session in Claude Managed Agents (beta) can mean isolating the activity of a single subagent. The API exposes a separate event stream per subagent for this purpose, nested under the session:

```
/v1/sessions/{session_id}/threads
```

These per-subagent streams are called session threads, and requests to them carry the `anthropic-beta: managed-agents-2026-04-01` header.